An economist at a research shop loses about two days each time she repeats the same study of a central bank, and she worries that automating it would mean giving up her own call. Balyasny Asset Management's Chief Economist kept that role while cutting the time. Chief AI Officer Charlie Flanagan said in an Anthropic interview published September 17, 2026 that the Chief Economist had configured an agent workflow for a recurring central-bank analysis. The workflow reduces the analysis from roughly two days to approximately 30 minutes, with the economist retaining review and judgment. Flanagan offered it as one example of what Claude Fable 5 has made possible at the firm, working together with Balyasny's own harness of data access, permissions and human-review controls.